For a PHP request to Claude Fable 5.2 to continue on `claude-opus-4-8` after a refusal, with the switch handled on the server, three details must line up in the Anthropic PHP SDK. The call goes through the beta namespace, the fallback model is listed as an array with a `'model'` key, and the beta header is supplied as a named argument:

```php
$reply = $client->beta->messages->create(
    model: 'claude-fable-5-2',
    maxTokens: 16000,
    messages: [['role' => 'user', 'content' => $question]],
    fallbacks: [['model' => 'claude-opus-4-8']],
    betas: ['server-side-fallback-2026-07-01'],
);
```

The list belongs in `fallbacks` and the header string belongs in `betas`.